**Turning a Python function into an MCP resource**

To make a Python function's return value available to Model Context Protocol (MCP) clients at a URI, a server written with the MCP Python SDK decorates the function and supplies two things: the URI and a `mime_type`. One decorator covers both a fixed URI like `docs://documents` (a direct resource) and a URI with a parameter (a templated resource, shown below). That decorator is `@mcp.resource()`.

```python
@mcp.resource(
    "docs://documents/{doc_id}",
    mime_type="text/plain"
)
def fetch_doc(doc_id: str) -> str:
    if doc_id not in docs:
        raise ValueError(f"Doc with id {doc_id} not found")
    return docs[doc_id]
```

In this code, `docs` maps document IDs to their contents.